# Worked example: inspecting an uninstalled Claude Code plugin from disk

Priya is writing a Claude Code plugin named `formatter` in the directory `./formatter`. She hasn't installed it, and it isn't in a skills directory. She wants to see its components and projected token cost, which is what `claude plugin details` reports, so she tries:

```bash
claude plugin details formatter
```

The command exits `1` with this message:

```text
Plugin "formatter" not found. Run `claude plugin list` to see installed plugins, or pass --plugin-dir <path> to load one from disk.
```

The failure happens because `details` describes only plugins that are loaded. Being installed counts, being found in a skills directory counts, and so does being passed through `--plugin-dir` or `--plugin-url` within the same command. Priya takes the last route:

```bash
claude --plugin-dir ./formatter plugin details formatter
```

This time Claude Code prints the plugin's name, version, description, and source. Under `Component inventory`, which lists skills, agents, hooks, MCP servers, and LSP servers, she confirms that her two skills and her hook were picked up.

She then checks `Projected token cost` to learn how many always-on tokens the plugin would add to every session. To see how her two skills compare, she reads `Per-component (rounded)`, where every skill, agent, and command has both an always-on and an on-invoke estimate.

Later she runs the same check on a second plugin that contains only hooks. Its report has no `Per-component (rounded)` section, because Claude Code omits that section for a plugin without skills, agents, or commands.